Each night, a food bank's scheduled Python job tells Claude what changed in donor arrangements. The volunteer maintaining it wants one call that lets Claude save its notes and hands back the last reply, however many file operations happen in between.

The Python SDK's tool runner drives the loop for the memory tool, Claude's store of files that persist across conversations. The memory tool object goes directly in `tools`:

```python
import anthropic
from anthropic.tools import BetaLocalFilesystemMemoryTool

client = anthropic.Anthropic()
memory = BetaLocalFilesystemMemoryTool(base_path="./memory")

runner = client.beta.messages.tool_runner(
    model="claude-opus-5-6",
    max_tokens=1024,
    messages=[{"role": "user", "content": "Remember that the dairy donor delivers on Fridays."}],
    tools=[memory],
)

final_message = runner.until_done()
print(final_message.content)
```

`runner.until_done()` returns the final message, and its `content` holds the reply. The runner lives under `client.beta`, but the memory tool itself requires no beta header.